**Q: Just to confirm: a Claude Security plugin scan never actually runs my code, so the exploit scenarios in the report weren't tested?**

Correct. According to the report spec of the Claude Security plugin for Claude Code, nothing in a scan executes the repository's code. No tests are run, no exploit is fired and no proof-of-concept is validated. Every finding is derived from reading the code, which includes the step-by-step **Exploit scenario.** that each finding carries. The spec states the rule for `CLAUDE-SECURITY-RESULTS.md` as "Never claim something ran that did not," and it directs the report writer to say that the findings come from reading rather than imply that an attack was demonstrated.